Priya's unattended release bot was built with the TypeScript Agent SDK (`@anthropic-ai/claude-agent-sdk`) and runs in a mode that skips per-action prompts, which suits almost everything it does. The exception is one MCP server that posts announcements to customers. She wants its tool calls reviewed without slowing down the rest of the session.

The `Query` object returned by `query()` has a method for this: `setMcpPermissionModeOverride(serverName, mode)`. It overrides the permission mode for the tools of a single MCP server with a mode stricter than the session's, and passing `null` clears the override.

```typescript
const q = query({ prompt: messageStream });
await q.setMcpPermissionModeOverride("announcements", "default");
```

The method requires TypeScript SDK v0.3.187 or later. It is only available in streaming input mode, the same constraint that applies to `setModel()` and `setPermissionMode()`.